**I'm poking around the Zoom plugin in anthropics/knowledge-work-plugins. What's the `zoom-mcp/whiteboard` skill for, and is it separate from the general Zoom MCP one?**

It is a dedicated skill in the partner-built Zoom plugin that gives Claude guidance for the plugin's bundled Zoom Whiteboard MCP connector. Its coverage is authentication, endpoints, ID mapping and tool workflows such as `list_whiteboards` and `get_a_whiteboard`. The skill's description says to prefer it when a request is specifically about Whiteboard MCP rather than general Zoom MCP, which has its own parent skill. Its front matter also marks it `user-invocable: false` and lists trigger phrases such as "whiteboard mcp", "list zoom whiteboards" and "zoom whiteboard id".